Tomasz has inherited a Windows video app from a colleague who left. Looking at the C# project, he sees a reference to one library but none to Zoom's own, and he wants to understand how the app ever reaches Zoom's code.

The Windows .NET setup in the Zoom plugin's SDK wrappers guide (`partner-built/zoom-plugin`, in `anthropics/knowledge-work-plugins`) has a DLL dependency chain with three links:

```
C# App (managed)
    ↓ references
ZoomVideoSDK.Wrapper.dll (C++/CLI mixed-mode)
    ↓ loads dynamically at runtime
videosdk.dll + dependencies (native)
```

The managed C# app references only `ZoomVideoSDK.Wrapper.dll`. That assembly is C++/CLI mixed-mode, containing both managed classes that C# can call and native C++ classes that call the SDK. The wrapper then loads the native `videosdk.dll` and its dependencies dynamically at runtime. A wrapper sits in the middle because the native Zoom SDKs are written in C++, so other languages need one to use them.